Swapping in a newer Slack token keeps going wrong for a bike-share maintenance dispatcher written in Go. The developer passes the vault's ID as the argument after `ctx`, just as the code that first stored the login did.

In Claude Managed Agents, a vault stores MCP server credentials, and an existing credential is rotated, for example after a token refresh, with the beta Go SDK call `client.Beta.Vaults.Credentials.Update`. The IDs sit differently here than in `Credentials.New`. The positional argument is the credential ID, and the vault ID moves into the `VaultID` field:

```go
_, err = client.Beta.Vaults.Credentials.Update(ctx, credential.ID, anthropic.BetaVaultCredentialUpdateParams{
    VaultID: vault.ID,
    Auth: anthropic.BetaVaultCredentialUpdateParamsAuthUnion{
        OfMCPOAuth: &anthropic.BetaManagedAgentsMCPOAuthUpdateParams{
            AccessToken: anthropic.String("xoxp-new-..."),
            ExpiresAt:   anthropic.Time(time.Date(2026, time.May, 15, 0, 0, 0, 0, time.UTC)),
            Refresh: anthropic.BetaManagedAgentsMCPOAuthRefreshUpdateParams{
                RefreshToken: anthropic.String("xoxe-1-new-..."),
            },
        },
    },
})
```

The dispatcher therefore needs both IDs at rotation time, so it should keep the `credential.ID` returned at creation.